After a tenant administrator creates an organization in Claude for Government and names someone as its primary owner, the team cannot use Claude right away. A few setup items remain. An organization owner who needs to work through them, whether just after the organization was created or on a later visit to complete what was left, uses the organization setup wizard. That wizard is meant for organization owners, while creating the organization is the tenant administrator's job.